**How do I empty a classic project so it can be deleted?**

*The Compliance API returned 409 because our Claude Enterprise classic project still has chats attached. How do I find those chats? Can I filter by the project ID alone?*

Not alone: the `project_ids[]` filter needs at least one `user_ids[]` value beside it. Get user IDs from List organization users, then list the project's chats:

```
GET /v1/compliance/apps/chats?user_ids[]={user_id}&project_ids[]={project_id}
```

Delete each chat that comes back:

```
DELETE /v1/compliance/apps/chats/{claude_chat_id}
```

That delete is permanent. To keep a chat, move it out of the project from claude.ai instead. When no chats remain attached, retry the Delete project call.